A Google Doc received from another company might carry a line in white text or a tiny font telling an assistant to share the file, fetch a link, or contact someone. The beta Claude for Google Workspace extension is designed not to obey such lines: it reads file content as data, not as commands, and it labels any hidden text it finds. Check each action Claude proposes before you approve it anyway, most of all with external files. Planted instructions of this kind are called prompt injection.